**Finding a session's sandbox again across webhook deliveries**

Reusing the sandbox that already serves a managed-agent session means remembering which sandbox it was. The Vercel self-hosted sandbox quickstart (anthropics/claude-quickstarts) explains that this memory must be external, because Vercel Sandbox provides neither tags nor a way to get a sandbox by name. For deployments that want reuse across deliveries of the webhook, the quickstart's optional home for that state is an attached Vercel KV store.